Custom tools and Anthropic-defined tools are different Go types, yet a Claude API request lists them in a single slice. The Anthropic Go SDK reconciles them with a union struct in which the chosen field says what kind of tool the entry holds. Your own tool goes in `OfTool`, and a tool that Anthropic defines goes in its matching `Of*` field. That union is `anthropic.ToolUnionParam`, the type of every `Tools:` entry.

```go
addTool := anthropic.ToolParam{
    Name:        "add",
    Description: anthropic.String("Add two integers"),
    InputSchema: anthropic.ToolInputSchemaParam{
        Properties: map[string]any{
            "a": map[string]any{"type": "integer"},
            "b": map[string]any{"type": "integer"},
        },
    },
}
tools := []anthropic.ToolUnionParam{
    {OfTool: &addTool},
    {OfWebSearchTool20260318: &anthropic.WebSearchTool20260318Param{}},
}
```